Before picking the two models for a Claude API request in which one model advises another, check their order. The model doing the advising has to be greater than or equal to the model named at the top level of the request; otherwise the API answers with a 400. This constraint belongs to the advisor tool (beta), which calls the top-level model the executor and the model configured on the tool the advisor.